**Choosing a thinking mode for a Claude request**

A developer who wants to control whether and how Claude thinks during a request to the beta Messages API has four configuration types available: `adaptive`, `enabled`, `between_tools` and `disabled`. The choice has to fit the requested model, because models differ in which types they accept. Omitting the setting also gives a model-dependent result. The configuration goes in the `thinking` field of the `POST /v1/messages` body.

```json
"thinking": {"type": "between_tools"}
```